Roles in Claude Enterprise are sets of permissions, and they come in three kinds. Admin roles (Primary Owner, Owner, Admin) determine who can change settings. The user role (User) covers what members can do in Claude, including capabilities, model access, and which tools Claude may use on their behalf. Custom roles are permission sets an organization defines when the built-in roles don't fit, and they can carry admin or user permissions.